An on-call lead is drafting the rules for how his team's Zoom listener should behave when the connection drops. He wants the smallest set that covers retrying, giving up, and who gets to listen.

The Zoom plugin for Claude answers with the "Minimal Reliability Policy" in its WebSockets runbook, which has three lines. Backoff should be exponential with jitter: each wait between reconnect attempts grows, and some randomness is added to it. Retries should be capped, with an alert raised after sustained failures. Finally, each environment should have only one active consumer per subscription stream.

Because the last rule is scoped by environment, he applies it separately in each one his team runs. The runbook names no specific delay or retry count, so those values are his to choose.